**Claude API key in a vault: still usable by sandbox code**

A Claude API key, or a Claude API access token, should not be given to an agent on Claude Managed Agents (beta), and vault storage does not change that. Sandbox code can use the credential to call the Claude API directly and do anything it allows, including starting or deleting sessions and using web search and web fetch. The agent's tool settings, approvals, and budget have no effect on those calls. In a `limited` environment they succeed only if `allowed_hosts` lets the sandbox reach `api.anthropic.com`.